**Porting a thinking-check setup between clouds**

A way of passing a beta that works on the Claude API should not be assumed to carry over to Amazon Bedrock, Google Cloud Vertex AI, Microsoft Foundry or Claude Platform on AWS. Platforms that offer a given beta share its name but accept it in their own ways. Before migrating code so that replayed `thinking` blocks stay valid, identify both the platform and the model, because the check runs only on some models. The betas concerned are the preserved-thinking ones, such as `thinking-binding-controls-2026-08-01`.